Google Cloud hosts two Claude offerings that support token counting: Claude Models on Google Cloud (Anthropic managed) and Claude Models on Google Cloud (Google managed). On each one, the feature is available for the Messages API with all models. Token counting determines how many input tokens a message contains before it is sent to Claude, and the figure it returns is an estimate. The two offerings have identical model coverage for this feature.